A team is porting a calendar scheduling bot from another model provider. Their conversation store labels each function's output with its own role, and the developer is hunting for the matching role name on the Claude API.

There is none to find. Some APIs separate tool use from the conversation or use special roles such as `tool` or `function`. The Claude API builds tools directly into the `user` and `assistant` message structure. Claude's request to run a tool is a `tool_use` block in an `assistant` message, and the output returns as a `tool_result` block in a `user` message, matched by `tool_use_id`:

```json
{
  "role": "user",
  "content": [
    {
      "type": "tool_result",
      "tool_use_id": "toolu_01A09q90qw90lq917835lq9",
      "content": "Tuesday 3pm is free"
    }
  ]
}
```

The porting job is to convert each specially labeled record into a block like this one.